**I've worked on other Anthropic SDKs. Am I right that the Python one should line up with TypeScript and Go, but not at the cost of feeling un-Pythonic?**

Yes. The CLAUDE.md guide in anthropics/anthropic-sdk-python tells contributors to try to match the TypeScript and Go SDKs on helper and option names, defaults, telemetry tags, model-visible strings and environment variables. When that parity conflicts with Python idiom, idiom wins. The example it gives is choosing a context manager over a `close` hook.

A contributor who picks idiom over parity should say so in the PR. Code comments are the wrong place for cross-SDK remarks: notes such as "matches the Go SDK" are kept out of them.